**What can be cached when using prompt caching with Claude citations?**

*We ask many questions about one long manual, with citations on. Should I be caching the citations Claude sends back, or something else?*

Cache the manual. Citation blocks that Claude generates in its responses can't be cached directly in the Claude API, but the documents those citations point to can be. Apply `cache_control` to the top-level `document` content block that carries the manual, for example `"cache_control": {"type": "ephemeral"}`.

Later requests that use the same document then benefit from the cached content. Citations keep working as usual, so Claude can still return supporting passages for its claims while the document content is cached.